Two requirements drop away once you create the certificate authority (CA) for a Claude Enterprise MCP tunnel yourself and have an Owner add it in claude.ai: the setup token, and access to `api.anthropic.com`. This holds whether you bring only the CA or the proxy's server certificate as well. One credential is still necessary for the tunnel stack that you deploy, and that credential is the connect token.